**Q: What's the folder layout for the Zoom Qt sample on Linux, and where does the built program go?**

The Zoom plugin's SDK wrappers guide shows a project named `videosdk-linux-qt-quickstart`. Its top level has a `README.md`, a run script called `run_qt_demo.sh`, and a `src/` folder. Along with the C++ files, `src/` contains these items:

- `CMakeLists.txt`, the build configuration for Qt6 or Qt5
- `config.json`, the session configuration
- `include/`, the Zoom SDK headers
- `lib/`, the Zoom SDK libraries
- `bin/`, the build output

The built program is the `VideoSDKQtDemo` executable, and it lands in `bin/` under `src/`.